**Q: How do I tell whether a participant's video is ready before I subscribe to it in the Zoom Video SDK for Windows?**

Check the user's `ZoomVideoSDKVideoStatus`. The Windows Video SDK API reference in the partner-built Zoom plugin (GitHub repository anthropics/knowledge-work-plugins) defines it with two booleans:

```cpp
struct ZoomVideoSDKVideoStatus {
    bool isOn;      // true = video is transmitting
    bool hasSource; // true = camera is available
};
```

The field that governs subscribing is `isOn`. When it is true, video is transmitting and subscribing is safe. When it is false, unsubscribe or skip that user. The second field, `hasSource`, describes the hardware: true means a camera is available, and false means the user has no camera. You get the struct by calling `getVideoStatus()` on the user's `IZoomVideoSDKRawDataPipe`.